**Q: We moved our developers onto Claude apps gateway and the settings I configured in the claude.ai admin console stopped applying. I was going to paste them all into the gateway config. Anything to watch for?**

What you're seeing is expected. Claude Code sessions that sign in through Claude apps gateway don't retrieve the server-managed settings from the claude.ai admin console. Deliver them through the `managed` block of the gateway's configuration instead, so your plan is mostly right.

Don't paste everything, though. Two keys must stay out of the `managed` block: `forceLoginMethod` and `forceLoginOrgUUID`. If either is included, some signed-in sessions exit at startup. Remove those two before you deploy the configuration.